**What you take on by issuing the tunnel proxy's certificate**

Running a Claude Enterprise MCP tunnel stack without a setup component also means running it without a renewal job. Put the server certificate's expiry date on your own schedule and renew ahead of it. Consider, too, who can request certificates from the issuing certificate authority (CA): a person with a connect token for the tunnel could pose as your proxy after getting that CA to certify the tunnel domain. Reserving the CA for the tunnel alone is the safeguard. Both obligations come with the option named "Your own server certificate".